An airport ground crew app logs each tool lookup that Claude makes. After the team switched search styles, the log's "search text" column went blank, because the code reads a single field name.

In the Claude API's tool search tool (Claude 4.5 and later models), each search appears as a `server_tool_use` block, and its `input` differs by variant. The regex variant puts the search in `pattern`. The BM25 variant puts it in `query`:

```json
{
  "type": "server_tool_use",
  "id": "srvtoolu_01ABC123",
  "name": "tool_search_tool_bm25",
  "input": { "query": "assign a baggage cart to a gate", "limit": 10 }
}
```

The logger should also treat `limit` as optional. Claude might include it to cap how many matching tools the search returns. It is an integer from 1 to 10,000, and the default is 5 when it is absent.